One global setting drives every Claude Sonnet 5 call at a game studio. The feature that writes one-line item descriptions feels sluggish and costly, while the agent that refactors the physics code does well. Lowering the setting everywhere would only move the problem. The effort parameter in the Claude Messages API is set per request with `output_config.effort`, so each job can have a level that matches it. Simple or speed-sensitive tasks suit `low`, which can significantly cut response times and costs, so item descriptions get `output_config={"effort": "low"}`. Agentic coding and complex reasoning benefit from higher levels. On Claude Sonnet 5, `high` is the default on the Claude API and fits coding and agentic tasks where quality matters more than speed or cost, and `xhigh` is meant for the hardest of them.